Partway through a project-planning conversation, Kwame sees that his agent needs to reach the team's Linear tracker, which he left out of its configuration. He would rather not abandon the run in progress.

Claude Managed Agents lets him update a session's `agent.tools` and `agent.mcp_servers` mid-session. A session is one run of an agent, and `mcp_servers` lists the MCP servers it connects to. He sends `POST /v1/sessions/$SESSION_ID` with this body:

```json
{"agent":{"tools":[...],"mcp_servers":[...]}}
```

Three conditions apply, according to the launch-your-agent skill's API reference. The change is session-local, so it affects only this session. It is a full replacement, so Kwame must resend every tool and server he wants to keep along with the new entry, such as `{"type": "url", "name": "linear", "url": "https://mcp.linear.app/mcp"}`. The session must also be idle, so he makes the call only when its status is `idle`.